**Go snippet for enabling search, bash, editor and code execution?**

*Need the exact field and struct names for the Anthropic Go SDK.*

Declare each Anthropic-defined tool as an `anthropic.ToolUnionParam` entry in your request's `Tools` slice, setting the `Of*` field for that tool to a pointer to its versioned `Param` struct:

```go
Tools: []anthropic.ToolUnionParam{
    {OfWebSearchTool20260318: &anthropic.WebSearchTool20260318Param{}},
    {OfBashTool20250124: &anthropic.ToolBash20250124Param{}},
    {OfTextEditor20250728: &anthropic.ToolTextEditor20250728Param{}},
    {OfCodeExecutionTool20260120: &anthropic.CodeExecutionTool20260120Param{}},
},
```

Copy the names carefully, because field and struct names do not always mirror each other: `OfBashTool20250124` takes `ToolBash20250124Param`, and `OfTextEditor20250728` takes `ToolTextEditor20250728Param`. Empty literals work for all four because their `Name` and `Type` zero values marshal correctly. Web search and code execution run on the server, while your code handles bash and text editor calls locally.